# Five Misconceptions About Bypassing Types in the Anthropic Java SDK

The Anthropic Java SDK lets code step outside its typed builders when calling the Claude API. `JsonValue` wraps raw JSON, `JsonMissing.of()` marks a parameter as deliberately absent, and the `putAdditional` methods add undocumented parameters. Each has limits that are easy to misjudge.

**"A documented parameter accepts only its documented type."** Its builder method also takes a `JsonValue`, for values that are undocumented or that the SDK doesn't support. This illustration supplies a string where a list is documented:

```java
MessageCreateParams params = MessageCreateParams.builder()
    .maxTokens(1024L)
    .addUserMessage("Hello, Claude")
    .model(Model.CLAUDE_OPUS_5_6)
    .stopSequences(JsonValue.from("STOP"))
    .build();
```

**"Then any field can be overridden that way."** Three can't on a Messages request: `model`, `maxTokens`, and a non-null `thinking` value. The SDK inspects them before sending, so `create()` and `createStreaming()` throw an `AnthropicInvalidDataException`.

**"A model with no constant needs a `JsonValue`."** That attempt hits the same exception. `Model` is an enum-like class, with no builder and no `toBuilder()`. It offers constants such as `Model.CLAUDE_OPUS_5_6` and an `of()` method for values that lack one.

**"`JsonMissing.of()` can drop any required parameter."** It works for only some. Omitting `model` or `maxTokens` from a Messages request makes both `create()` and `createStreaming()` throw.

**"`putAdditional` methods only ever add."** A value given to one of them can replace something the client sets, such as a header. When the same name was already set on the builder, the SDK can send both values. For security reasons, these methods should receive trusted input data only.